# Decision Record: Adopting Claude Tag Bundles for Shared Slack Access

**Status:** accepted

## Context

Our Claude Enterprise organization has three engineering channels in Slack, and Claude needs the same repository and plugins in each. We evaluated Bundles, managed through the Claude Tag API. The API is a beta restricted to Claude Enterprise organizations, with the beta header `experimental-claude-tag-2026-10-21`.

A Bundle gathers access under a name, for example connectors, repositories, plugins, credentials, and domains. Instructions for Claude are an optional extra. Attaching the Bundle to a Slack channel or workspace lets Claude work with a team's tools there.

## Fit

Bundles suit four needs:

1. Identical access in multiple channels or throughout a workspace
2. A pipeline that grants teams their tools
3. Withdrawing access previously given to a channel or workspace
4. Revising the instructions that go with a set of tools

The first need describes us today, and we expect the third when a project channel winds down.

## Options set aside

- **Claude Tag settings.** These are the route when instructions are meant for a single channel or workspace. Our goal is shared access, so they do not address it.
- **Terraform.** Managing Claude Tag with Terraform is the option for those already using Terraform, and we do not use it.

## Consequences

Two steps stay manual. An organization owner or Claude Tag admin creates the Bundle in claude.ai, and claude.ai is the only place it can be deleted.

Our automation covers attaching and detaching through the API. It can also edit parts of the Bundle, including its instructions, GitHub repositories, the plugins it loads, credentials for outside services, and its allowed and blocked domains.